**Briefing: AI Producer by OpusClip**

AI Producer by OpusClip is a plugin with a listing in the Claude marketplace, at claude.com/marketplace/plugins/ai-producer-by-opusclip. Its purpose, as the listing states it, is to "create an editable talking-head video in chat." A talking-head video is one in which a person speaks to the camera, and the word "editable" means that the result stays open to further changes after it is first put together.

The listing describes the work in three stages. The user begins by uploading footage. Next, the user directs the edit in chat, and four kinds of direction are named: cuts, captions, reframing and motion graphics. Cuts decide which parts of the footage remain, captions put text on screen, reframing changes how the picture is framed, and motion graphics are animated visual elements added to the video.

The third stage takes place in the AI Producer preview. After giving directions in chat, the user opens this preview and can either refine the video or export it. The work is therefore divided between two places: the chat, where the edit is directed, and the preview, where it is refined or exported.